**Comparison: Where Claude Stood Apart in Gradial's Model Evaluations**

Gradial, a platform whose AI agents execute enterprise marketing work, evaluates models continuously against real customer workloads. According to Anthropic's case study on Gradial's use of Claude Opus 4.7, one of the company's evaluation frameworks ran models through 25 real content execution tasks graded easy, medium and hard. The tasks ranged from adding compliance disclosure components to creating full dynamic web pages and emails with multi-section layouts and table structures.

| Dimension | What Gradial found |
|---|---|
| Content accuracy | The leading models all achieved near-perfect results. |
| Long context | The Claude models current at the time stood out for a 1-million-token context window with maintained reasoning quality. |
| Structural awareness | Those Claude models differentiated themselves in placing content within complex design systems. |

**Long context.** Doug Tallmadge, Gradial's co-founder and CEO, said: "When we can feed the model a full brand guideline document, a page's complete component structure, and detailed authoring instructions without needing to compress or chunk, the output quality goes up measurably." He added, "Less compaction means fewer lost constraints."

**Structural awareness.** Since accuracy of content was nearly level among the leaders, the difference showed in where content landed. Tallmadge, naming Opus without a version number, said it "often demonstrates better understanding of existing page structure" on tasks requiring precise component nesting. His example was placing a content card inside a specific sub-container rather than a generic parent element.

**Deployment.** A further factor reinforced the decision. Claude is available across AWS, Azure and GCP, which let Gradial meet compliance requirements for highly regulated customers in financial services and healthcare. The company deploys Claude both directly and through cloud providers.